**Q: I recall that the DCF skill in anthropics/financial-services treats it as a warning sign when terminal value passes 80% of enterprise value. Have I got that right?**

Yes. Anthropic's dcf-model skill, which builds discounted cash flow (DCF) valuations, says a terminal value above 80% of enterprise value suggests over-reliance on the terminal value, the part of the valuation that covers the time after the projection period. That is one of four terminal value mistakes on its list. The remaining three are using the wrong growth method (perpetuity versus exit multiple), using terminal margins that are inconsistent with steady-state assumptions, and applying the wrong discount period to the terminal value.